Claude Tag Bundles stay editable in claude.ai under Claude Tag read-only mode. Organization owners and Claude Tag admins can create a Bundle or change what it holds, including instructions, repositories, plugins, credentials, and domains. Some other people can make limited changes, and those who can edit a channel can also change that channel's own Bundle. Each of these edits can affect what Claude can use in a channel, so the mode doesn't fully lock Bundle access. The associated Claude Tag API is a beta for Claude Enterprise organizations only.